**The `/` list in the Claude for M365 sidebar**

Typing `/` in the sidebar of a Claude for M365 add-in shows the Skills available for the app you're in. Skills are reusable task recipes, and selecting one from this list invokes it directly. The list is filtered by app: Skills that aren't relevant to the current app are excluded. The same `/` step works in Claude for Excel, Claude for PowerPoint, Claude for Word, and Claude for Outlook.